The `session.error` case in a Python SDK stream loop handles errors from a Claude Managed Agents session (beta), which arrive as events on the stream. The handler reads `event.error.message` only when `event.error` is present and uses the string `"unknown"` otherwise. It prints the result and breaks out of the loop, so the client stops reading.

```python
for event in stream:
    match event.type:
        case "session.error":
            error_message = event.error.message if event.error else "unknown"
            print(f"\n[Error: {error_message}]")
            break
```